**`login_notice` in `gateway.yaml`**

`login_notice` is an optional top-level key in the Claude apps gateway's `gateway.yaml`. Its value is text of up to 500 characters that developers see when signing in. Because it is displayed before sign-in, anyone able to reach the gateway can read it. It requires Claude Code v2.1.319 or later on every gateway replica, and on the developer's machine too for the terminal screen.

```yaml
login_notice: This gateway is for Example Corp staff. For access questions, email it-help@example.com.
```